# Code Review: A First `plugin.json` for Claude Code

A teammate submitted a Claude Code plugin for review. Its manifest, the JSON file that names and describes the plugin, arrived with this layout and content:

```text
my-first-plugin/.claude-plugin/plugin.json
my-first-plugin/.claude-plugin/skills/hello/SKILL.md
```

```json
{
  "name": "my first plugin",
  "description": "wip",
  "version": "1.0.0",
  "author": {
    "email": "you@example.com"
  }
}
```

**Layout.** The manifest is in the right place, but the skill is not. `.claude-plugin/` should hold `plugin.json` alone, and components saved inside it don't load. Move the skill to `my-first-plugin/skills/hello/SKILL.md`, directly under the plugin root (the plugin's own directory).

**`name`.** The field is required and it is present, but it contains spaces, which it must not. Choose the value with care: besides identifying the plugin, it becomes the prefix on each skill and agent the plugin provides.

**`description`.** Users read this text when they look at the plugin in `/plugin`, so "wip" should give way to a real summary.

**`version`.** This one is optional. Keep it if you want its effect, which is that users stay on `1.0.0` until you change the value.

**`author`.** The object says who gets credit. Inside it, `name` is required and is missing here. `email` and `url` are both optional, so the email address may stay or go.

The corrected `my-first-plugin/.claude-plugin/plugin.json`:

```json
{
  "name": "my-first-plugin",
  "description": "A greeting plugin to learn the basics",
  "version": "1.0.0",
  "author": {
    "name": "Your Name"
  }
}
```